Maintainers of the Model Context Protocol (MCP) project hold merge rights in the areas they own. They may sponsor Members, other Maintainers and Specification Enhancement Proposals (SEPs), and they are included in roadmap and prioritization discussions. Each Maintainer is listed in `MAINTAINERS.md`, a file in the `modelcontextprotocol/modelcontextprotocol` repository on GitHub.